**Does everyone who signs in get the same view of stored files?**

*Hi, first week looking after our self-hosted Claude Managed Agents server. Two teammates listed files side by side and got very different results, and I'm wondering whether something is broken.*

Different results are expected if the two hold different roles. With the Files API, which is in preview on self-hosted servers, a person's role decides what they can reach. Administrators reach every file. The `developer` and `user` roles are restricted: people in them reach only what they uploaded themselves and the files of sessions that they can read. An administrator's list can therefore be much longer than a colleague's. Two people in restricted roles can also differ, since their uploads and readable sessions aren't the same.